**`bundle_id` in List Bundle Credentials**

`bundle_id` is the one path parameter of List Bundle Credentials, a beta Claude Tag endpoint of the Claude API. It is a string that holds the identifier of the Bundle whose credentials should be listed, and that identifier starts with `capp_`. An example value is `capp_011CZkZjLP1cWxj5EtMmdgbq`. The parameter sits between `bundles/` and `/credentials`:

```
GET /v1/organizations/claude_tag/bundles/{bundle_id}/credentials
```